Some instructions matter for only one reply, for example a request to keep that reply under 50 words. The Messages API has a beta way to show the model such an instruction for one turn, then leave it in the history without paying tokens for it on later turns. The mechanism is a message with `role: "system"` and `clear_at: "next_user_message"`, sent with the beta header `mid-conversation-system-clear-at-2026-08-21`. It is called a turn-scoped system message.